**Product descriptions from Claude need a fixed shape and a consistent tone. What's the most dependable lever?**

Show it what you want. Examples in the prompt are one of the most reliable ways to steer Claude's output format, tone and structure. The technique is called few-shot or multishot prompting, and a few well-crafted examples improve both accuracy and consistency.

Include 3–5 for best results. In your case, that means three to five finished product descriptions with the shape and voice you are after. Wrap each in `<example>` tags and the group in `<examples>` tags so they are distinguishable from your instructions. This works as a general technique on current models, including Claude 4.6 and later and Claude Haiku 4.5.